**When a signed upload URL covers neither header**

A Python MCP connector that receives files from Claude may find that its signed URLs protect neither `Content-Length` nor the write-once condition. With `boto3`, that is what the default signature does in some regions. The remedy is to build the client with the bucket's own region and pass `Config(signature_version="s3v4", s3={"addressing_style": "virtual"})`. A separate problem comes from bucket names: one with a dot lands the URL on a host shared by all customers, so a dot-free name is needed. Both points concern the experimental MCP File Uploads and Downloads extension.